A healthy prompt-caching setup on the Claude API has its cache breakpoints in place and keeps dynamic content out of the cached prefix. Inspecting the request covers those two points, but the responses have to be examined as well, because invalidation happens silently. If the responses report zero cache reads, the quick health check has failed no matter how the request looks. The field to inspect for a nonzero value is `cache_read_input_tokens`.